**Q: I'm sketching a dashboard for our agent runs. What top-level keys should I expect when I retrieve a Managed Agents session through the Claude API?**

The example 200 response of the beta Get Session endpoint (`GET /v1/sessions/{session_id}`) is an object with `type: "session"` and these top-level fields:

- Identifiers: `id` (such as `sesn_011CZkZAtmR3yMPDzynEDxu7`), `environment_id` (`env_...`), `vault_ids` (an array of `vlt_...` values) and `deployment_id`
- Descriptive and state fields: `title`, `status` (such as `"idle"`) and `metadata`
- Timestamps: `created_at`, `updated_at` and `archived_at`
- Setup: `agent`, `async_tools`, `budget` and `resources`
- Results and consumption: `outcome_evaluations`, `stats` and `usage`

In that example, `archived_at` and `budget` are `null`, `metadata` is an empty object, and `async_tools` is `{"type": "disabled"}`.